**Artifact types** is a group of settings on the Claude for Government **Config** page, located under **Product availability**. Release 2026.11.24.1 created the group and changed the page to show the Design settings and the Slides settings together inside it.